**My plan was to poll until the bucket's status stops being `draining`, then clean up. How long should the timeout be?**

No timeout would work, because `draining` never ends by itself. A customer-owned S3 bucket used with Enterprise Frontier Safeguards (EFS, in beta) gets that status after you detach it from its last workspace. Only two actions move it out: attaching the bucket to a workspace again, or deleting its External Storage, which is Anthropic's record of the bucket.

To retire the bucket, delete the External Storage through the Admin API. Keep the bucket, and Anthropic's access to it, until that delete finishes. On Claude Platform on AWS you can't delete the record once a workspace has used the bucket. Whenever the delete isn't available to you, talk to your Anthropic account team before removing Anthropic's access.